A university library connects its catalog tools to Claude over a Claude Enterprise MCP tunnel. Setup has just added a new certificate authority (CA) because the old one was lost, and the administrator wants to restart everything and see whether it works.

One check comes before serving the new certificate: confirm with OpenSSL 3 that the stored CA signed the stored server certificate. On Docker Compose, run this in the deployment directory on the first host:

```bash
sudo openssl verify -no-CApath -no-CAstore -CAfile data/ca.crt data/tls.crt
```

Continue only when the output says `OK`. With any other result, revoke nothing. Helm installs run the same `openssl verify` check against `ca.crt` and `tls.crt` from the `mcp-tunnel` Secret. If the tunnel is a research preview one in claude.ai, this applies on release 3.0.0 or later.